**Before and After Claude Code: Four Anthropic Workflows Compared**

Anthropic's article "How Anthropic teams use Claude Code," dated July 24, 2025, described how several internal workflows changed once teams adopted its agentic coding tool. The table sets four side by side, using the figures Anthropic gave.

| Team | Earlier situation | With Claude Code | Reported result |
|---|---|---|---|
| Security Engineering | "design doc → janky code → refactor → give up on tests" | Asked Claude for pseudocode, guided it through test-driven development, checked in periodically | More reliable, testable code |
| Inference (members without ML backgrounds) | An hour of Google searching | Claude explained model-specific functions | 10-20 minutes, described as an 80% reduction in research time |
| Growth Marketing | Hours of copy-pasting | A Figma plugin identified frames and swapped headlines and descriptions | Up to 100 ad variations, at half a second per batch |
| Data Infrastructure | Kubernetes clusters stopped scheduling pods | Claude read dashboard screenshots and guided the team menu-by-menu through Google Cloud's UI | 20 minutes saved during the outage |

The results differ in kind. Security Engineering's gain concerned quality, while the other three were stated as time.

Two rows leave out detail. The Data Infrastructure diagnosis was pod IP address exhaustion, and once it was found Claude provided the exact commands for creating a new IP pool and adding it to the cluster. The Inference team also had a second use that carried no time figure. When it needed to test functionality in an unfamiliar language like Rust, team members explained what they wanted to test, and Claude wrote the logic in the native language of the codebase.